**Q: My understanding is that with Anthropic's advisor tool I pay Opus prices only for what the advisor does, not for the whole request. Have I got that right?**

Yes. With the advisor tool, launched in beta on the Claude Platform on April 9, 2026, advisor tokens are billed at the advisor model's rates and executor tokens are billed at the executor model's rates. The executor is the model running the task, such as Sonnet or Haiku, and the advisor is the model it consults, such as Opus. Anthropic says the overall cost stays well below running the advisor model end-to-end. Its reasoning is that the advisor generates only a short plan, typically 400-700 text tokens, while the executor handles the full output at its lower rate.